Automatic import, which copies earlier work into an Enterprise Admin Console organization, migrates sessions in the Claude and Code tabs on Claude Desktop 5.11492.0 or later. Sessions land in their custom groups in the sidebar, and tasks keep their connected folders. Sessions in the Claude tab keep their attached files, with exceptions. Files attached to Code sessions and some Claude tab attachments aren't migrated. These include configuration files such as `CLAUDE.md`, `.mcp.json`, and `.env`, and files that a nearly full disk had no room for.